**Keeping partial replies out of saved batch output (Rust)**

A pipeline that stores the text of every successful request from Claude's Message Batches API can end up keeping refusals and truncated replies, because those can arrive inside `MessageBatchResult::Succeeded` too. The guard in the Anthropic Rust SDK is to check `&result.message.stop_reason` before trusting `result.message.text()`. Accept the text as complete for `Some(StopReason::EndTurn)` alone, importing `StopReason` from `anthropic::types::messages`.

```rust
MessageBatchResult::Succeeded(result) => match &result.message.stop_reason {
    Some(StopReason::EndTurn) => println!("{}", result.message.text()),
    other => eprintln!("Stopped: {other:?}"), // such as refused or cut off
},
```